**The `color-scheme` meta tag in an MCP App for Claude**

The `color-scheme` meta tag, placed in an MCP App's document head with both schemes declared, opts the document into whichever mode the host is in.

```html
<meta name="color-scheme" content="light dark" />
```

Browsers give an iframe document an opaque canvas backdrop when its `color-scheme` differs from the embedding page. That backdrop is white in light mode and near-black in dark mode. With the tag in place, the browser drops it, and the CSS `light-dark()` values in Claude's style tokens resolve correctly.